The permission mode menu in Claude for Outlook sits in the row with the + button at the message box and offers "Ask before edits". If the menu is hidden, an administrator's settings are keeping Claude asking before edits. A mode that was chosen earlier on the device is not erased by this. It stays saved and takes effect again for anyone the administrator's settings don't cover, or once the administrator removes those settings. Deleting the add-in's data on the device clears the saved mode.